**Web search is enabled for us, so Claude Tag should be able to open any URL I paste in Slack, right? It keeps saying the site isn't allowed.**

No, the web search setting has no effect on which links Claude can open. When you paste a URL or ask Claude Tag to read a page, the request goes out from the channel's sandbox, which is the isolated workspace where Claude runs. That sandbox reaches only the websites your organization's setup allows. Web search is a different path that runs on Anthropic's servers, so Claude may find a page by searching and still be unable to open its link. To get the URL to open, your admin has to allow that website.